**How many plugins does the Claude marketplace have, and what are they for?**

The Plugins page of the Claude marketplace, at claude.com/marketplace/plugins, lists 2453 plugins. It sums up their purpose in one line: "Bring the tools you already use into every Claude conversation." In other words, the page pitches a plugin as a way of making a tool that is already part of your work available while you talk with Claude. The listings cover varied ground. Among them are entries for CrowdSec operations, for CKEditor 5 integration in JavaScript projects, for client meeting preparation, for catalog discovery in Informatica Intelligent Data Management Cloud, and for building and deploying on Val Town.